**Q: If Fusion can't work out the mass of one of my variants, I assume design-space-explore just puts a 0 in that cell as a placeholder?**

No. In the Claude for Manufacturing plugin, the `design-space-explore` skill follows the rule that "a property the model could not compute is absent, not zero." A CAD variant with no mass reading is unmeasured, which is different from being massless. The distinction matters once the variants are compared in a trade study. On a weight criterion where lower is better, a variant reported with zero mass would win outright, although nobody knows what it weighs. The skill therefore leaves the property absent. The same rule covers any property the Autodesk Fusion model could not compute.